**Claude Code in a worktree won't edit a config file in my main checkout. Bug?**

No, that is worktree isolation working as designed. A session is isolated when you start it with `--worktree` (without `--tmux`) or when Claude moves it with the `EnterWorktree` tool. In such a session, Claude Code blocks any `Edit`, `Write` or `NotebookEdit` call whose target path lies in the main checkout. Claude edits its own copy of the files inside the worktree instead. When the file in the main checkout really has to change, you have two options: make the edit yourself, or start an interactive Claude Code session in the main checkout and ask for the change there.